A network engineer at a shipping firm sets a proxy variable on office machines through MDM. The organization's Owner then adds other environment variables in the claude.ai console, and the engineer worries that he must copy the proxy value there too.

On Claude Code v2.1.223 or later he doesn't need to, because the managed `env` block merges per key across admin-controlled sources. An entry in endpoint-managed settings (MDM or `managed-settings.json`) applies whenever server-managed settings (the console configuration, on Team and Enterprise plans) leave that variable unset. It also applies while a cached server value for the same variable is withheld pending server confirmation. His `HTTPS_PROXY` entry can stay in MDM.

Two groups don't merge per key: the telemetry variables, which move as one unit, and routing variables paired with a credential key such as `apiKeyHelper`.